**Q: What's the JSON for hooking a Node MCP server up to Claude for Desktop?**

Give the server a name under `mcpServers` in `claude_desktop_config.json`, the configuration file of Claude for Desktop, along with a `command` and its `args`. For a Model Context Protocol server named "weather" on macOS or Linux:

```json
{
  "mcpServers": {
    "weather": {
      "command": "node",
      "args": ["/ABSOLUTE/PATH/TO/PARENT/FOLDER/weather/build/index.js"]
    }
  }
}
```

Claude for Desktop learns two things from this entry: that an MCP server named "weather" exists, and that it is launched by running `node /ABSOLUTE/PATH/TO/PARENT/FOLDER/weather/build/index.js`. Replace the placeholder with the absolute path to your built server, save the file, and restart the app.